**How the MCP Inspector's OAuth flow begins**

The MCP Inspector starts its OAuth flow by connecting to the MCP server URL and receiving a `401` response. When that response carries a `WWW-Authenticate` header, the header points at the protected-resource metadata URL, given as `resource_metadata`, and optionally names the scopes the request requires. Next, the Inspector fetches the server's protected-resource metadata and authorization-server metadata, from which it learns the endpoints and the supported grants.